**Four mistaken beliefs about on-demand compaction**

These corrections apply to on-demand compaction on the Claude API (beta `compact-2026-09-04`), in which a separate request returns a signed `compaction` block summarizing earlier messages.

*"The conversation has to pause until the summary is ready."* It does not. The application goes on taking turns while the compaction request is in flight, sending the full history each time. The obligation during that period is to leave everything already sent unedited.

*"Any slice of the history can be summarized."* The request must hold exactly the messages of a request sent earlier. Two conditions explain the rule. The turns that are kept verbatim must follow the summarized messages with nothing between them. In addition, the first kept message must not be one that the API merges into the last summarized message, which happens when both have the same role or when the kept message has `role: "system"`. A cut placed between two consecutive `user` messages breaks the second condition.

*"Custom instructions hide earlier thinking from the summarizer."* That describes threshold compaction with custom instructions on models with preserved thinking, where earlier thinking is omitted. The on-demand summarizer is given the whole conversation, thinking and all, whether or not `instructions` is set.

*"A response without a block ends the conversation."* When no summary could be written, the application has options. It can send the request again with more room, or with fewer messages, following what `stop_reason` indicates: `max_tokens` means the summary was cut off, and `model_context_window_exceeded` means that the summarization prompt had no room. It can also skip the summary and keep going.